To try two refactoring plans from the same starting conversation, Dmitri duplicated the session's file in his object store under a new name. The duplicate still pointed at the original session throughout.

The Claude Agent SDK has a proper branch operation for sessions kept in a `SessionStore`, the adapter that mirrors transcripts to an external backend. In TypeScript, `forkSession({ sessionStore })` is not a byte copy. It reads the source entries, rewrites every `sessionId` field, remaps message UUIDs, and appends the transformed entries under a new key.

The SDK does not use an adapter-level copy or a `CopyObject` shortcut, because that would produce what Dmitri got: a transcript that still references the old session ID. He should call `forkSession` with his store instead of copying objects. The store-backed Python function is `fork_session_via_store()`.